To see which project tag keys an organization has, a caller of the Claude API's beta organization endpoints sends a GET request to the collection path, with no key ID in it. The keys come back in newest-first order. This operation is named List Project Tag Keys, and its method and path are:

```
GET /v1/organizations/apps/project_tag_keys
```